`safe_replace` counts occurrences of `old_text` before it changes anything. In this Python sample for the `str_replace` command of the Claude API's text editor tool (`str_replace_based_edit_tool`), a count of 0 returns "Error: No match found", a count above 1 returns `f"Error: Found {count} matches"`, and a count of exactly 1 performs the replacement and returns "Successfully replaced text". Reading uses `encoding="utf-8"`, and writing adds `errors="replace"`.

```python
def safe_replace(file_path, old_text, new_text):
    """Replace text only if there's exactly one match."""
    with open(file_path, "r", encoding="utf-8") as f:
        content = f.read()

    count = content.count(old_text)
    if count == 0:
        return "Error: No match found"
    elif count > 1:
        return f"Error: Found {count} matches"
    else:
        new_content = content.replace(old_text, new_text)
        # Write ? for invalid Unicode, since an error here would leave the file empty
        with open(file_path, "w", encoding="utf-8", errors="replace") as f:
            f.write(new_content)
        return "Successfully replaced text"
```